**Q: Can a marketplace entry use a command as its source and still pass the `validate-plugins` action?**

Only if the plugin is named in `command-exempt`. That input of the `validate-plugins` action in anthropics/claude-plugins-community lists plugin names allowed to use a `{"source":"command"}` source, and it defaults to `""`. Listed names skip invariant I5, the SHA-pin requirement, and they skip step 30, which clones and validates external plugins. They are still constrained under invariant I9, the shell-metacharacter rule: `source.command` must be plain space-separated words made of the characters `[A-Za-z0-9._/=:-]`. A command source on any plugin that isn't listed still fails.